**How to assemble a Rivet event-driven Zoom backend, and what to check**

These steps follow the "Rivet Event-Driven API Orchestrator" guide in the Zoom plugin, a partner-built Claude plugin in the anthropics/knowledge-work-plugins repository. The result is a Node.js service that receives Zoom webhook events and acts on them through Zoom's APIs.

1. **Create the clients.** Instantiate one or more Rivet module clients.
2. **Attach the handlers.** Register the webhook event handlers.
3. **Begin listening.** Start the receiver or receivers and expose the `/zoom/events` endpoint or endpoints.
4. **Act on events.** From inside the event handlers, call the typed endpoint wrappers.
5. **Finish the work.** Persist state and tokens, and return user-visible results.

Once the service is running, traffic moves along the path that the guide sets out as its architecture. Zoom Events enter through Rivet's `webEventConsumer` and go on to the business logic, which calls Rivet's `endpoints.*` to reach the Zoom APIs.

The guide names four key risks for this design, and each one can be turned into a check on the finished build:

- **Incorrect per-module endpoint port mapping:** confirm that each module's endpoint is mapped to the right port.
- **OAuth redirect/state mismatch:** confirm that the redirect and state values in the OAuth flow match.
- **Scope mismatch for endpoint calls:** confirm that the app's scopes match the endpoints that the handlers call.
- **Event payload drift across versions:** confirm that the handlers still fit the event payloads when versions change.

For further detail, the guide points to the rivet-sdk examples, the rivet-sdk multi-client pattern and the rivet-sdk runbook.